`/v1/compliance/apps/sessions/local` is the path of the Compliance API's local session endpoints, which list sessions that ran on users' machines and return their transcripts. A session is one conversation with Claude in an app or agent, such as Claude Code in a terminal. The endpoints are read-only and available only to Claude Enterprise organizations. The local session list has no user filter, so a request cannot be limited to particular people. Coverage of some products on this path is in beta.